**I've kept three latency fixes so far. Should I test the fourth on top of them?**

No. In a measured latency search on a Claude API workload, where many changes are weighed on an eval, each lever outside the model x effort x thinking sweep gets one measurement against the baseline, meaning your current setup. It isn't measured against the changes you've kept so far. If it were, the order in which you happened to test things would decide the verdicts, because changes interact. Stacking has its own later stage, where sets of changes are switched on together and run on the best model, effort and thinking configurations.